**Troubleshooting: Python or TypeScript SDK calls for EFS customer-owned storage fail**

This entry covers Admin API calls made with the Anthropic Python or TypeScript SDK to set up customer-owned storage on Google Cloud Storage. Customer-owned storage is part of Enterprise Frontier Safeguards (EFS, beta) and holds a workspace's Sealed Safety Data in your own bucket.

*Start with the error text.* When the API refuses a request, the SDK call fails, and the error's text contains the entire response body. Print it and look for `error.details.error_code`. The C#, Go, Java, PHP and Ruby SDKs behave the same way.

*The request returns 401.* The `org:admin` access token is short-lived. Get a fresh one, update `ANTHROPIC_AUTH_TOKEN`, and retry.

*The token is set, but the SDK seems to ignore it.* Check whether `ANTHROPIC_API_KEY` also exists in the process environment. With both variables present, the SDK picks the API key and your access token is never sent. Remove the key before you run the program:

```bash
unset ANTHROPIC_API_KEY
```

*External Storage calls work, but attaching to a workspace doesn't.* An External Storage is Anthropic's record of your bucket, and the SDK adds the EFS beta header to those calls on its own. Workspace requests that set `inference_data_privacy`, which is how storage is attached and detached, don't get that treatment. Confirm that your code passes `efs-2026-10-01` to the SDK on those requests.

Make these checks in the environment where the failing program runs, since the variables in your own terminal may differ from the ones that a scheduled job sees.